A computer science student has watched an eval task fail twice and does not want a fix yet. He only wants to understand what the agent did wrong.

Asking for an explanation is well supported in the StockPilot workshop from anthropics/cwc-workshops. Its `.claude/CLAUDE.md` tells Claude Code, about requests to explain, "This is where you add the most value — be generous." It then lists what a generous explanation includes. Claude Code should walk through transcripts line by line, count tool calls by name and compute token costs. It should compare a section of the before-agent's prompt with the matching skill file. It should also draw the connection from the specific failure to the general principle.

The student can point at the failing task and ask why it failed. The transcripts involved are stored in `evals/reports/<timestamp>/<agent>.json`.